**Briefing: three sample scenarios in Anthropic's Code Modernization Playbook**

**Context.** The playbook's chapter "Real-world code modernization use cases" covers four ways to apply agentic coding tools like Claude Code: language migration, platform modernization, architecture transformation and integration modernization. Its premise is that modernizing code removes technical barriers that keep organizations from implementing innovative customer experiences and operational improvements. The scenarios for the first three use cases are summarized below. Each is labeled a sample scenario and leaves the company unnamed, and the outcomes are the playbook's own claims.

**Insurance (language migration).** An insurance company moved its claims processing system from C to Java with Claude Code. The team began with analysis: Claude examined the existing architecture and produced detailed diagrams, which exposed hidden dependencies and business logic.

**Retail (platform modernization).** A retail chain used Claude Code to convert self-hosted infrastructure to AWS Lambda functions, so that automation scheduled with cron gave way to real-time updates. The scenario reports that the 24-hour delay in inventory updates was eliminated and that stock could be checked across stores in real time.

**Financial services (architecture transformation).** A financial services firm used Claude Code to decompose a monolithic trading system into microservices. Claude Code analyzed millions of lines of code and identified natural service boundaries around order management, risk calculation and settlement processing. The reported gains were independent deployment of services, automatic scaling based on load patterns, and fault isolation. The example given for fault isolation is that a failure in settlement doesn't impact order placement.